**Setting the release channel and the Quick Entry shortcut for Claude Desktop**

An administrator who wants to choose between the `stable` and `staggered` release channels, or to set a default shortcut for Quick Entry, gained a managed key for each in Claude Desktop v3.1623.0, released on 2026-10-20. The channel is the enum key `releaseChannel`, and the shortcut is the string key `quickEntryDefaultShortcut`. Deployments without MDM, and bootstrap configuration, write the channel inside `autoUpdate`:

```json
{"autoUpdate": {"releaseChannel": "<stable|staggered>"}}
```

The shortcut goes inside `workspace`:

```json
{"workspace": {"quickEntryDefaultShortcut": "<string>"}}
```